When Claude for M365 cannot read, save, or delete saved chat history, the failure event it sends to Anthropic may show how full the Office add-in's browser storage is. Provided the browser reports a storage estimate, the event includes the bytes the add-in currently holds there and the maximum number of bytes the browser allows, with no rounding applied. This pair of browser-estimated values is called the storage figures on a usage event.